After packages change in a Zoom Video SDK React Native project, the pods and Gradle dependencies should be reinstalled as one response to platform build or runtime trouble. Version compatibility between React Native and the package also needs confirming, and the native bridge files and linked binaries need validating. The Zoom plugin, a partner-built Claude plugin in the GitHub repository anthropics/knowledge-work-plugins, gives this advice in the React Native troubleshooting guide of its video-sdk skill.